**What an `environment_variable` credential does at egress**

A credential of the `environment_variable` kind is substituted into outbound requests at egress, the point where a request goes out. It is stored in a vault, the Claude Managed Agents (beta) resource for credentials that Anthropic manages on the developer's behalf. This kind is distinct from the vault's MCP credentials, which are OAuth credentials with auto-refresh or static bearer tokens.